**Q: Is there a good prompt I can paste into Claude Cowork to get a role spec for a new hire?**

Anthropic recommends this one for opening a role in Claude Cowork:

```
I'm opening a new role on my team. Walk me through the intake: what this person will own, the must-have versus nice-to-have skills, the level and reporting line, and what good looks like at 90 days. Push back where I'm vague. Then write the role spec in our standard format and list what's still open for the recruiter.
```

Before running it, point Cowork at a working folder containing your role spec template, leveling guide and team charter, so "our standard format" refers to a real file. The prompt works with or without the Human Resources plugin.